# Worked example: leaving Claude Code running through a usage limit

Dana starts a long refactor in an interactive Claude Code session (v2.1.234 or later) signed in with her claude.ai subscription. Partway through, she reaches her plan's 5-hour usage limit, and this line appears under the prompt:

```text
Usage limit reached · wrapping up · limit resets 3:45pm · clau.de/wrap-up
```

Claude is now working on the wrap-up allowance, which lets it continue briefly to reach a stopping point. That work counts toward her weekly limit. Once the allowance ends, she can run `/usage-credits` at the prompt or wait for the reset. She chooses to wait, leaves the session open, and walks away while Claude Code stands ready to continue automatically.

What she finds on returning depends on what happened in between.

- **Her laptop slept for an hour, and 3:45pm passed during the sleep.** The sleep exceeded roughly 30 minutes and covered the reset, so the screen reads `Your usage limit has reset`. Nothing proceeds until she presses `Enter`.
- **Her laptop slept for ten minutes, or woke before 3:45pm.** Claude Code continued without her.
- **The task continued and then needed approval.** Permission prompts still apply to a continued task, so it may be paused on one. Had it run into the limit a second time, a new wait would have begun.

She may also see the one-line session recap, a summary of the session so far that is on by default for all plans and providers. It runs to 400 characters at most, the same cap as `/recap` output. If she didn't want it, she would turn off **Session recap** in `/config`. The automatic recap never appears in non-interactive mode.